**Back in September 2026 our schema check failed on `authorityHost` in the Microsoft 365 entry, yet Claude Desktop still worked. Can we ignore the validator?**

No, the grace period had an end date. Claude Desktop v1.40609.0 (2026-08-27) deprecated `authorityHost` on the Microsoft 365 `managedMcpServers` entry, and the published bootstrap JSON schema began rejecting it, so tools that check against the schema fail such a configuration. The app itself kept mapping `authorityHost` to `azureCloud` until October 7, 2026, 12:00 PM Pacific Time, which explains why it still worked for you.

After the cut-off the entry is rejected and the connector is unavailable until rewritten. For a GCC High tenant, replace `authorityHost` with `azureCloud: "us-gov-high"`.